**Reach of the Legacy ZDR rules for Claude Opus 5.6**

Legacy ZDR, Anthropic's legacy zero data retention arrangement, doesn't automatically extend to Claude Opus 5.6: not every organization that holds it is eligible to use the model under it. The eligibility rules have boundaries of their own. They don't apply to requests that use Enterprise Frontier Safeguards (EFS), and they don't apply to apps that use App Attest. An organization that is eligible should also know that its eligibility might not extend to requests made under the Cyber Verification Program.